Some of a wind-farm reporting agent's actions prompt the engineer for sign-off, while others leave the run hanging with no prompt at all. The silent ones all involve tools from the company's MCP server.

Claude Managed Agents streams these as a separate kind of event, and either kind can pause with an evaluated permission of `ASK`. A Java loop using the Anthropic SDK needs a branch for each and must send a confirmation for every paused call:

```java
var ask = Optional.of(BetaManagedAgentsAgentEvaluatedPermission.ASK);

if (event.isAgentToolUse()) {
    var call = event.asAgentToolUse();
    System.out.println("[Using tool: " + call.name() + "]");
    if (call.evaluatedPermission().equals(ask)) confirm.accept(call.id(), approve(event));
} else if (event.isAgentMcpToolUse()) {
    var call = event.asAgentMcpToolUse();
    if (call.evaluatedPermission().equals(ask)) confirm.accept(call.id(), approve(event));
}
```

Both helpers are application code: `approve` makes the decision, and `confirm` is a `BiConsumer<String, Boolean>` that sends a `BetaManagedAgentsUserToolConfirmationEventParams` with `ALLOW` or `DENY`.